A 401 Unauthorized response from Zoom, as the Zoom plugin's OAuth token lifecycle guide describes it, means the access token is expired or invalid. The access token is the 1-hour credential that authenticates API requests. The guide's action depends on what the app holds: refresh the token if a refresh token is available, and otherwise re-authorize. The condition matters because the guide notes that the S2S OAuth and Chatbot flows do not have refresh tokens.